Contract analysis, due diligence, compliance, and litigation are the four uses that one Claude Marketplace listing says global law firms and Fortune 500 enterprises have for a Claude-powered legal product. That product is Harvey, whose listing calls it "the operating system for legal and professional services." The description of who uses Harvey and for what comes from Harvey as the provider.